**`usage` and token counting for browser use requests**

The `usage` field of a Claude Messages API response reports the exact input token count for a request that declares the browser use tool, `browser_toolset_20260801`. Figures such as the roughly 6,600 tokens of definition overhead for the default members are approximations, while `usage` gives the real number after the call. Before a request is sent, the token counting endpoint can provide an estimate of the count.